**The `{amount, currency}` shape of `usage.list_cost`**

`usage.list_cost` on a Claude Managed Agents session gives the session's cumulative consumption priced at public list rates. It has two parts, `amount` and `currency`. `amount` is a string containing an integer, and the unit is the minor unit, cents. An `amount` of "500" therefore stands for $5. Code that displays dollars has to parse the string as a number and divide by 100.